**Errors that call for a change, not a resend**

Retry loops assume that a second attempt can succeed where the first failed. Several Claude errors instead report a condition in the request, the conversation or the account, and someone has to change that condition.

The clearest case involves thinking blocks, the reasoning content that an application returns to the Claude API on later turns. A block that fails the prefix check produces a 400 `invalid_request_error` saying "The block is bound to a different conversation." Submitting that history again gives the same result. Repairing the code that edited the history does not rescue the conversation either, as long as the edit is still there. Progress requires either `thinking.block_binding.prefix_mismatch_behavior` set to `"drop_block"` together with its beta header, or removal of the affected thinking blocks.

A second case is a 400 ending in `block_binding: Extra inputs are not permitted`. Here the request carried `thinking.block_binding` but lacked the `thinking-binding-controls-2026-08-01` beta header. The remedies are to supply the header, enable thinking, or delete the field.

Account conditions form the third group. A model that needs data retention answers with a 400 `invalid_request_error`: "In order to access this model, your organization or workspace must have data retention enabled." Claude Mythos models report this condition as a 404 `not_found_error`. Since a 404 may equally mean that you lack access to the model, have your account team confirm access before you enable retention.

On Claude Platform on AWS, all requests may come back with `"Outbound web identity federation is disabled for your account"`. One command, executed a single time in each AWS account, resolves it:

```bash
aws iam enable-outbound-web-identity-federation
```